Deciding which people may use Claude in Slack takes one choice, and that choice covers direct messages just as it covers channels. An organization on a Team or Enterprise plan makes it on the Claude Tag page: open the row with `Edit`, pick an option, and finish with `Save`. The Claude Tag row that holds this choice is labeled `Who can tag Claude`.